Measuring paid marketing depends on the channel. Leads, meetings and pipeline influenced show how events and sponsorships performed, whereas engagement, leads and cost per lead apply to sponsored content. Display/programmatic is read through impressions, view-through conversions and cost per thousand impressions (CPM). Cost per click (CPC), click-through rate (CTR) and cost per acquisition (CPA) are shared by search ads, which add conversion rate, and social ads, which add CPM and return on ad spend (ROAS). This mapping appears in the Channel Selection Guide of campaign-plan, a skill in Anthropic's marketing plugin.